**I'm kicking off research for a new product and have nothing but a few topic ideas. Where would I begin with the Automations.app keyword plugin for Claude?**

Begin with keyword-discovery. In the Claude marketplace listing for Keyword Research Skills by Automations.app, this is the skill intended for the start of research on a market or product. It finds keyword ideas from four kinds of input: seed topics, customer language, first-party query exports, and authorized keyword data. The topic ideas you already have would serve as seed topics, and the wording your customers use and exports of your own query data are also among the inputs it works from.